**Q: How do I sign in to the Claude Console? What are my options?**

The Claude Console login screen gives you two options for getting into your Console account. The first is "Continue with Google," which authenticates you with your Google account credentials. The second is "Continue with email," where you type your email address and receive a message containing a login link. Pick Google if you want to use your Google email address and password, and pick email if you prefer to sign in from a link sent to your inbox. One exception applies: if you belong to an organization that has configured single sign-on (SSO) for the Console, you are redirected to your SSO provider when you try to log in.